**What does the `call` method of a Ruby tool for Claude receive? I expected a hash to dig through.**

You read named fields through methods. In the Anthropic Ruby SDK, a tool (a function that Claude can use) is built from two classes. The input class inherits from `Anthropic::BaseModel` and lists its fields with `required`. The tool class inherits from `Anthropic::BaseTool`, points at the input class with `input_schema`, and implements `call`. The argument to `call` exposes each declared field, as in `expr.lhs`, `expr.rhs` and `expr.operator`.

```ruby
class CalculatorInput < Anthropic::BaseModel
  required :lhs, Float
  required :rhs, Float
  required :operator, Anthropic::InputSchema::EnumOf[:+, :-, :*, :/]
end

class Calculator < Anthropic::BaseTool
  input_schema CalculatorInput

  def call(expr)
    case expr.operator
    when :+ then expr.lhs + expr.rhs
    when :- then expr.lhs - expr.rhs
    when :* then expr.lhs * expr.rhs
    when :/ then expr.lhs / expr.rhs
    else raise ArgumentError, "Unsupported operator: #{expr.operator}"
    end
  end
end
```